**Where does self-hosted Claude Managed Agents store the key that signs workers' tokens, and how would I force a new one?**

It sits in your database, in the `store_config` table under the key `worker_token_key`. Make sure every server has stopped, then delete the row:

```sql
DELETE FROM store_config WHERE key = 'worker_token_key';
```

The new release generates another key when it starts.

You need this if you rotated the encryption key because it might have leaked. That rotation alone leaves a gap: whoever holds the earlier encryption key plus an old backup can still sign workers' tokens. The time to delete the row is during the upgrade, immediately after you back up the database.